**What do I pass to `AnthropicBedrockClient` in place of `AnthropicBedrockCredentialsHelper.FromEnv()` when the token comes from our own config?**

Pass an `AnthropicBedrockApiTokenCredentials` object. In the Anthropic C# SDK, it carries the Amazon Bedrock bearer token in `BearerToken` and the AWS region in `Region`, and you bring it in with the `Anthropic.Bedrock` namespace:

```csharp
using Anthropic.Bedrock;
using Anthropic.Models.Messages;

var client = new AnthropicBedrockClient(
    new AnthropicBedrockApiTokenCredentials
    {
        BearerToken = "your-bearer-token",
        Region = "us-west-2",
    }
);

var response = await client.Messages.Create(new MessageCreateParams
{
    Model = "us.anthropic.claude-opus-4-6-v1",
    MaxTokens = 1024,
    Messages = [new() { Role = Role.User, Content = "Hello!" }],
});
```

Claude Opus 4.6, like other models numbered 4.6 or lower, lacks support for API version `2026-10-21` on Bedrock. The latest SDK defaults to it and can get a 400 back, so pin the last major version before it.